`ast.parse(f.read(), file_path)` performs the syntax check in a Python helper for edits made by the Claude API's text editor tool (`str_replace_based_edit_tool`). The helper opens `.py` files in `"rb"` mode. An `OSError`, `SyntaxError` or `ValueError` becomes a "Verification failed: {e}" string, and any other file type gets "No checks defined for this file type".

```python
def verify_changes(file_path):
    """Run tests or checks after making changes."""
    try:
        # For Python files, check for syntax errors
        if file_path.endswith(".py"):
            with open(file_path, "rb") as f:
                ast.parse(f.read(), file_path)
            return "Syntax check passed"
        return "No checks defined for this file type"
    except (OSError, SyntaxError, ValueError) as e:
        return f"Verification failed: {e}"
```